**I'm reviewing the Craft.io MCP server before we connect it to Claude. Which tools touch work items, and does Claude have to handle items one by one?**

Claude is not limited to one item at a time. The tools list on Craft.io's Claude marketplace page includes seven tools for work items, two of which are bulk operations:

```
create_item
get_item
list_items
delete_item
add_item_comment
bulk_create_items
bulk_update_items
```

Going by their names, `create_item`, `get_item` and `delete_item` act on a work item, `list_items` lists them, and `add_item_comment` adds a comment. The pair `bulk_create_items` and `bulk_update_items` covers creating and updating several items together. For your review, note that the set includes a deletion tool, `delete_item`.